`tool()` is the decorator in Claude's Python Agent SDK for defining MCP (Model Context Protocol) tools with type safety. Applied to an async function, it produces an `SdkMcpTool`.

```python
def tool(
    name: str,
    description: str,
    input_schema: type | dict[str, Any],
    annotations: ToolAnnotations | None = None
) -> Callable[[Callable[[Any], Awaitable[dict[str, Any]]]], SdkMcpTool[Any]]
```

`name` is the tool's unique identifier, and `description` says in human-readable form what it does. `input_schema` defines the input parameters as a type or dict. The optional `annotations` argument gives behavioral hints to clients.